A reissue patent, identified by the `RE` prefix, gets specific handling in the `fto-triage` skill of the ip-legal plugin in Anthropic's claude-for-legal repository. `RE` is one of three prefixes that the freedom-to-operate skill tells Claude to flag, alongside `D` and `PP`. The skill says to treat a reissue as a utility patent and to add two flags, one for §252 intervening rights and one for the recapture rule.